**Q: I'm reading the `CommandHandler` class in the Zoom plugin's Windows Video SDK example, and I figured it grabs the command channel in its constructor. Am I reading that right?**

No. In that example, from Anthropic's knowledge-work-plugins repository, the constructor sets `m_cmdChannel` to `nullptr`. `CommandHandler` gets its `IZoomVideoSDKCmdChannel*` lazily: the first time it sends, it calls `m_sdk->getCmdChannel()` on the `IZoomVideoSDK` pointer that it was given. If the channel is still null after that call, the send method returns false. `SendToUser` adds one earlier check and returns false when the target user is null. Its opening lines show all three steps:

```cpp
if (!user) return false;

if (!m_cmdChannel) {
    m_cmdChannel = m_sdk->getCmdChannel();
}

if (!m_cmdChannel) {
    return false;
}
```